**Q: Which industries are most exposed because they still run on old systems?**

Anthropic's Code Modernization Playbook names four sectors as "ripe for disruption" because they remain heavily dependent on legacy systems: financial services, healthcare and pharma, retail, and manufacturing. It says this dependence creates opportunities for innovative competitors to capture market share by offering superior digital experiences and operational efficiency.

The playbook points to a different weak spot in each. Many banks struggle with real-time processing, healthcare and pharma face aging drug development and clinical trial infrastructure, many retailers operate inventory systems developed decades ago, and manufacturers deal with vendor lock-in from proprietary automation code.